**Worked example: a 47-minute skew blocks a correlation**

The `root-cause-capa` skill in Anthropic's Claude for Manufacturing plugin includes an illustrative case of what Claude should say when plant clocks cannot be reconciled.

*The question.* Can a spindle-load trace be correlated with inspection results?

*The evidence on timing.* The historian export carries naive timestamps, meaning they have no timezone. The plant's context block records a 47-minute skew between the historian and the MES (manufacturing execution system), not re-checked since the export path changed in July. In the plugin, observed skew comes from the `onboarding` skill's offset self-check, which cross-correlates one event recorded in two systems and reports the measured difference. The skill's reference values that measurement over declared configuration, because it reflects what the clocks did rather than what somebody believes.

*The refusal.* Since alignment cannot be verified, the skill requires a refusal, with no approximate matching and no hedge. The example answer explains: "A 47-minute error is larger than the window I'd be reasoning inside, so any correlation I drew would be unsafe." The reference holds that differing systems' timestamps are not wrong, since they answer different questions, but unreconciled they can bury a gap of hours inside a confident causal claim.

*What survives.* The answer continues with lot clustering: "all 14 failures trace to LOT-77219 and none to LOT-77188. That analysis does not depend on the clocks." The reference rates this answer as more useful than a correlation because it says which conclusions survive and which do not.

*The contrast.* A verified alignment would be reported with its residual uncertainty, as in "Aligned to within about two minutes". The bare word "Aligned" would not count as useful.